Letting a model know its token allowance for an entire agentic loop is possible on Claude Opus 5.6 through a beta feature. Developers upgrading from any of Claude Opus 4.1, 4.5, 4.6, 4.7, and 4.8 are encouraged to give it a try while tuning their applications. The feature is called a task budget, and requests that rely on it must send the beta header `task-budgets-2026-03-13`.